`GET /v1/organizations/spend_limits/audit` is the Claude apps gateway admin endpoint that returns the spend-limit mutation trail, the record of changes made to spend caps. Each event shows who changed which cap and includes snapshots from before and after the change. Events come back newest first. The endpoint is part of the admin API that the gateway serves once `gateway.yaml` has an `admin:` block and the gateway has been restarted.